A volunteer who maintains a food bank's scheduling site opens the package list for the first time in years. Several libraries are many versions behind, and one has been abandoned by its author. The site still runs, so he asks himself whether any of this deserves his limited weekend hours.

The `tech-debt` skill in Anthropic's Engineering plugin, found in the GitHub repository anthropics/knowledge-work-plugins, treats this as dependency debt, one of six types of technical debt. A dependency is outside code that a project relies on. The skill's examples are outdated libraries and unmaintained dependencies, and the risk it lists is security vulnerabilities, written in its table as "Security vulns".

The volunteer's old libraries match the first example, and the abandoned package matches the second. He lists both as dependency debt and notes security vulnerabilities as the reason to weigh them.